**Code review: moving a service to Anthropic Java SDK version 3**

*Pull request title:* Upgrade `anthropic-sdk-java` to version 3

**Reviewer:** This change raises the version number of our dependency on the Anthropic Java SDK, the library from the `anthropics/anthropic-sdk-java` repository, and touches nothing else. Which instructions did you use for the upgrade?

**Author:** None so far. I saw that version 3 exists and edited the number in our build file. Is there a documented route?

**Reviewer:** There is. Upgrading this SDK to version 3 is done by following the migration guide, meaning the instructions for getting from an earlier version to the new one.

**Author:** I expected those steps to sit next to the Java code in the repository. Where should I look?

**Reviewer:** Look in the Claude API docs. The `anthropics/anthropic-sdk-java` repository sends people there for the version 3 upgrade, so the migration guide in the Claude API docs is what this pull request should follow.

**Author:** I will go through that guide, apply it to our Java service and update the branch.

**Reviewer:** Please also say in the description that the move to version 3 followed the migration guide, and then request another review.